**Confirming which model answered**

*Question from someone adding logging:* My Python loop tries `claude-haiku-5-5` and then `claude-sonnet-5-5` on the Claude API whenever a request is refused. How do I tell from a log line that the handoff to the second model happened?

*Answer:* Print two fields from the final response after the loop:

```python
print(response.model, response.stop_reason)
```

When Claude Haiku 5.5 declines and Claude Sonnet 5.5 answers, the line reads:

```text
claude-sonnet-5-5 end_turn
```

The first value names the model that produced the response you're holding, which is the second one in your list. The second value is `end_turn` rather than `refusal`, so that model didn't decline. If both models had declined, the stop reason printed would be `refusal`.